A travel-booking company maintains three separate agents: one that consults destination specialists, one that launches bulk fare comparisons, and one that asks another model to review itineraries. The developer would like a single agent with all three abilities and is looking for where to configure it.

In Claude Managed Agents (beta), the place is the `multiagent` block of the agent's definition, which has a `type`:

```json
{
  "multiagent": { "type": "multiagent_20261001" }
}
```

With `multiagent_20261001`, one agent can use all three approaches together. Subagents take tasks the agent delegates. Dynamic workflows are programs the agent writes to run many agents in the background. An advisor is a model the primary thread consults while doing the work itself. Each can be turned on or off, so the developer can disable whichever a product doesn't need. On Amazon Bedrock, the block takes only the `coordinator` type.